**Can I take `gen_ai.input.messages` from an Anthropic SDK trace span and parse it as a Messages API `messages` array?**

Not as it stands, because the shape is different. The three content attributes on Anthropic SDK OpenTelemetry spans (`gen_ai.system_instructions`, `gen_ai.input.messages` and `gen_ai.output.messages`) are JSON strings in the message format of the OpenTelemetry GenAI conventions. Each message is `{"role", "parts": [...]}`, and each part has a `type`. A user message looks like this:

```json
[{"role":"user","parts":[{"type":"text","content":"Why is the sky blue?"}]}]
```

A system prompt is recorded as `[{"type":"text","content":"Answer in one short sentence."}]`.

These attributes appear when `traces.content_mode` is `content`, and the default `metadata_only` mode leaves them out. The tracing is in beta, so attributes can change between versions.